Claude Tag uses extra context in Slack since the beta update announced on August 13, 2026, which has it draw on the entire channel, its memory, and standing instructions before deciding whether to respond. Anthropic stated on that date that the extra context did not, at that time, count toward usage or spend limits on any plan. The changelog's wording was "doesn't currently count," so the statement describes the situation as of the announcement.